Priya, a platform engineer at a logistics company, wrote a small service that should admit her organization's Claude agent and turn everyone else away. Before registering it, she wants to know how it will be tested.

Her service is a gateway in Claude Tag's **Federated agent access**, and the **Connect a gateway** dialog runs a connection check against it. The check makes two requests, each an empty `POST` to the gateway address itself. Nothing is appended after the host, so for `https://gateway.example.com` that exact address must answer.

Passing requires two different answers:

- A token whose subject isn't her organization has to be rejected with 401 or 403.
- A token for her **Control subject** has to be accepted with a 2xx status.

Priya therefore makes sure the bare address handles an empty `POST` and distinguishes those two tokens.